Having a good-looking offer box did not answer the questions a SaaS growth lead still had before launch. Which visitors should see it? Could people using a keyboard or screen reader get through it? And how would she find out whether the shorter headline beat the longer one? Popups Design & Copy - Automations.app, found among the plugins in the Claude marketplace, goes past design and copywriting to planning. Its listing says it plans three things: targeting, which decides who is shown the popup; accessibility checks; and A/B tests, in which two versions are compared. Her audience question falls under targeting, the keyboard and screen reader worry under accessibility checks, and the headline contest under an A/B test. The listing describes the plugin's role in these three areas as planning them.